**I already have the two-action ZDR Deny in place on Claude Platform on AWS. What gets appended to harden it completely?**

Your Zero Data Retention (ZDR) Deny on `CreateBatchInference` and `CreateFile` stops creation only. For a workspace that must never hold files or batches, append seven more entries, three for files and four for batches, so that `Action` reads:

```json
"Action": [
  "aws-external-anthropic:CreateBatchInference",
  "aws-external-anthropic:CreateFile",
  "aws-external-anthropic:GetFile",
  "aws-external-anthropic:ListFiles",
  "aws-external-anthropic:DeleteFile",
  "aws-external-anthropic:GetBatchInference",
  "aws-external-anthropic:ListBatchInferences",
  "aws-external-anthropic:CancelBatchInference",
  "aws-external-anthropic:DeleteBatchInference"
]
```

Leave the `Resource` as the workspace ARN, and keep an Allow policy attached too, since the Deny grants nothing even in its longer form.